**Q: For a quick estimate, I just multiply my gross revenue by my 22% federal bracket, right? Is that what the tax-season-organizer skill does?**

No. The gotchas.md file of the tax-season-organizer skill, part of Anthropic's small-business plugin, lists that shortcut as a bad pattern and calls the result "wildly wrong". Its illustration uses made-up figures:

```
Gross revenue: USD 120,000
Tax estimate: USD 120,000 × 22% = USD 26,400  ← wildly wrong
```

The good pattern applies the bracket rate to net profit, meaning revenue minus expenses, and does so only after subtracting the self-employment (SE) tax deduction. Expenses come off first, the deductible part of SE tax comes off next, and the bracket rate applies to what remains.